A recipe app's backend developer has told his trend-watching agent where the Notion server lives, but the list of what the agent may use is still blank. He is unsure how many entries it needs and how one of them points back to the server.

The Field monitor quickstart for Claude Managed Agents uses exactly two entries under `tools` in its `agent.md`. The first is the agent toolset, `type: agent_toolset_20260401`. The second is `type: mcp_toolset`, which refers to an MCP server through `mcp_server_name`:

```yaml
mcp_servers:
  - name: notion
    type: url
    url: https://mcp.notion.com/mcp
tools:
  - type: agent_toolset_20260401
  - type: mcp_toolset
    mcp_server_name: notion
```

The value `notion` in `mcp_server_name` is the same string as the `name` of the server declared under `mcp_servers`, and that shared name ties the toolset to the server.